**Alert specification: watching `programs.efs` from a Ruby job**

*Purpose.* After our platform removes a customer's Enterprise Frontier Safeguards (EFS) eligibility mark on Claude Platform, a job rereads the user profile and reports whether the EFS status cleared.

*Trigger.* The clock starts when the mark is removed, which happens only after the customer's traffic has moved off EFS. An operator may have turned off **EFS eligible** on the user profile in the Claude Console, or a service may have sent the API request, which is the same one documented for the zero data retention (ZDR) mark.

*Logic.* The function receives a freshly retrieved user profile and the seconds elapsed since removal.

```ruby
def efs_status(profile, elapsed_seconds)
  return :cleared if profile.programs.efs.nil?
  return :waiting if elapsed_seconds < 600
  :needs_review
end
```

Ruby represents the cleared field as `nil`. A port would compare against `None` in Python or Rust and `Optional.empty()` in Java. The underlying value is `null`, and C# and Go name the field `Programs.Efs`.

*Responses.*
- `:cleared` is the usual result within seconds.
- `:waiting` means the job should retrieve the profile again.
- `:needs_review` means a value persists after 10 minutes. Some features might still be in effect, so someone contacts our Anthropic account team.

*Known exception.* Anthropic may also have approved the customer's own application, and removing our mark doesn't end that approval. For such a customer the field can stay populated, or clear and later regain its value. The reviewer then confirms that the traffic moved, since that move is what ends EFS through our platform.